**Q: What happens if our admins do nothing about the restricted send tools in Claude's Microsoft 365 connector?**

On Team and Enterprise plans, 11 email-sending, calendar, automatic-reply, and Teams messaging tools carry a limit on Always allow, the setting that lets Claude act without asking. For tools an admin hasn't set to Always allow, users must approve each use until the limit is removed on or after December 9, 2026. Any tool an admin hasn't set by then changes to Always ask, unless the whole connector is set to Blocked.

Organizations that have enabled HIPAA aren't part of these changes to default blocks and limits. They get no notice, and neither setting Always allow nor adding the connector for the first time ends the limit.